Priya, a backend tech lead, has an architecture review coming up and only a page of rough notes about replacing a queueing component. Her team expects an RFC (request for comments), a written proposal that reviewers can discuss, and she usually loses an afternoon staring at empty headings.

Claude Cowork fits this job. Claude Academy describes it in an engineering use case called "Write the design doc or RFC," listed at about 10 minutes. The result is a structured proposal with prior art (what has been tried before) and trade-offs already filled in. Priya puts her notes and RFC template in one folder, points Claude at it, connects tools such as Confluence and GitHub, and asks for a draft. She then adds the parts only she knows.